A front-end developer at an online fitness studio is working on the class screen. While an instructor teaches over Zoom, the list of people on screen should update as the class goes on.

For that goal, the partner-built Zoom plugin for Claude (in the repository anthropics/knowledge-work-plugins) points to Pattern 3 of its guide "Retrieve Meeting Details and Subscribe to Events". Pattern 3 is client-side SDK events, which come from the Zoom Meeting SDK on the client side. The guide lists its uses as in-meeting participant events and real-time UI updates, and a live roster involves both. The plugin skills to combine are `zoom-rest-api` → `zoom-meeting-sdk`. The scope suits the job as well: the Meeting SDK is meeting-specific and delivers only events for the joined meeting, while webhooks and WebSockets send events for every meeting in the account and must be filtered by meeting ID.